`token-efficient-tools-2025-02-19` and `output-128k-2025-02-19` are beta headers to remove when Messages API code written for Claude Opus 4.1 or earlier moves to Claude Fable 5.2. The same group of steps adds two stop reasons, the values that say why a response ended, that the code must begin handling:

```text
refusal
model_context_window_exceeded
```

Prompts from those older Opus models should also be reviewed against Anthropic's prompting best practices before they run on `claude-fable-5-2`.